# Building a TRES Address Book from Transaction History

The TRES Finance plugin (`tres-finance-plugin`) lives in the GitHub repository `anthropics/claude-plugins-community`. Its README describes it as the official TRES Finance plugin for Claude Code and lists three areas of work: blockchain accounting workflows, ledger management and transaction analysis. The plugin is made up of skills, each a set of written instructions for one job.

One of these skills is `tres-export-3rd-party-contacts`. A third-party address is one that the organization does not own, such as a counterparty in its transactions. The skill extracts all such addresses from a TRES Finance environment and exports them as an XLSX workbook, which users turn into a contacts list. The work is divided in two: the skill assigns extraction, deduplication and enrichment of the unidentified addresses to Claude, and leaves only the labelling to the user.

The workbook has two tabs. "Contacts" matches the TRES contacts template and is ready for import; the user fills in names and tags there and then imports the sheet back into TRES. "Address details" holds enrichment data, namely the network, transaction counts and fiat volumes, which helps the user work out who each address belongs to.

Row order follows activity. After duplicates are removed, the addresses are sorted by total fiat volume, defined as inflow plus outflow, from highest to lowest. The most active counterparties therefore appear at the top, and the skill notes that these are typically the ones a user will want to label first.